**Q: Screen sharing in the Zoom Video SDK for Web: same call for sending and viewing, or different ones?**

They are different calls. To receive a screen share, use `startShareView()` together with the `active-share-change` event. To send one, use `startShareScreen()`, and check `isStartShareScreenWithVideoElement()` to pick the correct element type for the share.

The Zoom plugin's video-sdk/web skill, in Anthropic's knowledge-work-plugins repository, treats receiving and sending as two separate use cases. Both point to `examples/screen-share.md` for the patterns, and the receiving side also points to `examples/event-handling.md` for the `active-share-change` event. The element-type check appears again among the skill's key learnings.